**Q: Claude Tag can't verify guests in our shared Slack channel, fine. I figured I could get around it by asking Claude from a different conversation to post there for me. Shouldn't that work?**

No, the same guest check covers that route. When **How should Claude work in channels with guests** is set to **Restrict** for the target channel's scope and the channel's membership can't be verified, Claude Tag also refuses requests made from another conversation, such as asking it to post a message in that channel. You can recognize this refusal by its ending: "shared across multiple workspaces and Claude can't verify whether it includes guests". The cause is the target channel's unverifiable membership, most often because it's shared across a Slack Enterprise Grid organization.